**Removing the Bash tool from Claude's context in Claude Code**

Taking the Bash tool out of Claude's context altogether calls for a deny rule that matches every Bash command. Claude Code offers two spellings for such a rule and treats them as equivalent. One is the tool name alone, `Bash`, and the other puts a wildcard in parentheses, `Bash(*)`. A scoped deny rule such as `Bash(rm *)` behaves differently, leaving the tool available and blocking only matching calls.